**Q: New here. Our repo has Claude's Code Review turned on, but my draft PR got no review, and neither did a contributor's PR from their fork. Is something broken?**

Nothing is broken. Code Review's automatic reviews skip draft pull requests and pull requests from forks. For either kind, request the review with a comment command, posted as a new top-level comment on the open pull request:

```text
@claude review
```

A comment command runs on a draft, so you can get a review before marking it ready. For a pull request from a fork, the commenter needs write access to the base repository. On forks, comment `@claude review` each time you want a review, even after `@claude review always`, the command that otherwise subscribes a pull request to reviews on push.